**One URL for the server, another for the browser**

Starting a Linked billing approval splits the work: your server sends the details, and the customer's browser gets a redirect that carries your `client_id` plus a `request_uri` returned to the server. The server's call is a pushed authorization request, POSTed to `https://auth.claude.com/v1/oauth/par`. The browser's destination afterward is `https://auth.claude.com/oauth/authorize`. Both endpoints belong to the Claude Platform OAuth beta, during which endpoints and parameters can change.